**Sample size in the Claude Sonnet 5.5 cache duration comparisons**

The sample behind each cell of Anthropic's prompt cache duration comparisons on Claude Sonnet 5.5 is three sessions, and only two for the 6-minute-pause figures. A difference of a few percent between such averages is not a clear effect. One check shows the amount of noise. Without pauses, the keep-alive strategy sends none of its cache-refreshing requests and so matches the plain 5-minute setting, yet the two differed in cost by as much as 23% within a single run.